A game studio stores its Claude Code plugins in the same repository as its art and level data. Nadia, the tools programmer, wants Claude Code to check out only the two folders that the catalog needs.

The `sparsePaths` field handles this. On a marketplace source of type `github` or `git`, it is an array of directories for a sparse checkout, a checkout limited to the listed directories.

```json
{
  "source": "github",
  "repo": "pixel-studio/game",
  "sparsePaths": [".claude-plugin", "plugins"]
}
```

Nadia can write the field in settings herself, or pass `--sparse` to `claude plugin marketplace add`, which sets it.

A teammate suggested adding `skipLfs` too. Claude Code accepts that field on `github` and `git` marketplace sources, but it has no effect, so adding it changes nothing about what is fetched.